"Build good habits for working with AI" is a section of the Claude Academy course AI Fluency for Scientists (beta). It teaches seven habits, on the premise that how you work with an AI affects the result as much as what you ask for. The habits apply to any task and any AI tool, and they bring better results while the thinking and the decisions stay yours.